Fetching one Zoom Contact Center user profile and listing users' profiles call for different OAuth permissions. Per the granular scopes reference in the Zoom plugin for Claude (anthropics/knowledge-work-plugins), a single profile is read with `contact_center:read:user:admin` and the list with `contact_center:read:list_users:admin`. Changing a profile or a user's status needs `contact_center:update:user:admin`. To create a profile an app needs `contact_center:write:user:admin`, and to remove one it needs `contact_center:delete:user:admin`.